**`fallback_credit_token` outside message threads**

`fallback_credit_token` carries the credit from a refused Claude request in the fallback credit beta. Unless it came from a message thread, it is stateless, meaning the API keeps nothing about it, and it has no cap on uses while it lives. Its life is 5 minutes, measured from the refusal, after which a retry receives a 400 error or the reason `expired`. There is no endpoint for reading or revoking it, and token counting rejects the field.